**What does `server.json` describe in the MCP Registry?**

*Someone told me the MCP Registry uses a `server.json` for Model Context Protocol servers like mine. Someone else mentioned Server Cards. Are these rival formats? What goes in the first one?*

`server.json` is the MCP Registry's standardized format for describing an MCP server. It covers four areas: the server's identity, its packages, its runtime configuration, and its capabilities. The MCP Registry Working Group owns the schema.

The two formats are not meant to compete. Server Card is a format owned by the Server Card Working Group, and the Registry Working Group coordinates the `server.json` schema with that group so that Server Card stays a coherent subset of it. The Registry charter calls for tight coordination between the groups to avoid schema divergence.